**`/v1/compliance/groups` and `/v1/compliance/groups/{group_id}/members`**

`GET /v1/compliance/groups` lists groups in the Claude Compliance API, and each record carries an `rbac_group_...` ID. `GET /v1/compliance/groups/{group_id}/members` takes one of those IDs and returns that group's members. Call the first path, then call the second for every ID it returned. Neither path contains an organization UUID, which sets them apart from `/v1/compliance/organizations/{org_uuid}/roles`. Both requests send a Compliance Access Key in `x-api-key` and the version header `anthropic-version: 2026-10-21`.

```bash
curl --fail-with-body -sS -G \
  "https://api.anthropic.com/v1/compliance/groups" \
  -H "x-api-key: $ANTHROPIC_COMPLIANCE_ACCESS_KEY" \
  -H "anthropic-version: 2026-10-21"

curl --fail-with-body -sS -G \
  "https://api.anthropic.com/v1/compliance/groups/rbac_group_01P9qRsTuVwXyZa2BcDeFgHjK/members" \
  -H "x-api-key: $ANTHROPIC_COMPLIANCE_ACCESS_KEY" \
  -H "anthropic-version: 2026-10-21"
```